**`display_name` on connector events**

`display_name` is a field on connector events in the Claude for Government Compliance API. It holds the connector's name as typed, and it is included when that name has capital letters. It arrived with release 2026.11.06.1, which changed the Admin Console to accept capitals in connector names. One caution applies: changing only a connector's capitals can reset members' tool choices for it and ask them to connect again.